**Q: We advertise a mobile app on Snapchat. I assumed the app measurement skill in the Snapchat Ads – Automations.app plugin works by going through individual user records one at a time. Is that right?**

No. The plugin's Claude marketplace listing says snapchat-ads-app-measurement does its review from aggregate reports. With those reports, the skill looks at three things in a Snapchat Ads setup: app acquisition, the install-to-event funnel, and how app attribution is set up. For an app advertiser, that means bringing summarized Snapchat Ads reporting to snapchat-ads-app-measurement when you want acquisition, the path from install to event, or attribution setup reviewed.